For months a historical-trivia generator on `claude-opus-5-5` let the Claude API choose which model answers after a decline. Now its developer wants to name that backup model himself and is hunting for whatever new beta flag the change needs.

No new flag is involved. Server-side refusal fallbacks come in two forms on the C# SDK's beta messages call (`client.Beta.Messages`), and both use the same beta value. The current request carries the API's `"default"` form:

```csharp
Fallbacks = new Default(),
Betas = ["server-side-fallback-2026-07-01"],
```

The array form names the fallback model, and only the first line changes:

```csharp
Fallbacks = new([new("claude-opus-4-8")]),
Betas = ["server-side-fallback-2026-07-01"],
```

Both forms are documented only for the Claude API and Claude Models on Google Cloud (Anthropic managed), so the trivia generator can use either one while it stays on those platforms.